**How do I jump from the text to its comment in Claude Docs? Ctrl+Alt+M doesn't do it on my German keyboard.**

Normally you put the cursor in the commented text with nothing selected and press Ctrl+Alt+M (Cmd+Option+M on Mac). Focus moves to the comment, and Escape returns the cursor to where it was. Pressing the shortcut again from the text opens the next comment on the same words.

On some Windows keyboard layouts, such as German, Russian, and Greek, Ctrl+Alt+M still adds a comment to selected text but doesn't open the comment at the cursor. Use the comments beside the text instead: press Escape to leave the text, then Tab until you reach them.